# How to move PDF tables into an Excel file with pdfplumber and pandas

These steps follow the `pdf` skill of the research-agent demo in Anthropic's claude-agent-sdk-demos repository, which uses the Python library pdfplumber for text and table extraction.

**1. Look at the text first.** The command-line tool pdftotext, part of poppler-utils, writes a PDF's text to a file. The `-layout` flag preserves the layout, and `-f` and `-l` set the first and last page.

```bash
pdftotext -layout input.pdf output.txt
pdftotext -f 1 -l 5 input.pdf output.txt  # Pages 1-5
```

In Python, pdfplumber's `page.extract_text()` likewise extracts text with layout.

**2. List the tables.** Open the file in a `with` block. `page.extract_tables()` returns the tables on a page, and each table can be read row by row.

```python
import pdfplumber

with pdfplumber.open("document.pdf") as pdf:
    for i, page in enumerate(pdf.pages):
        tables = page.extract_tables()
        for j, table in enumerate(tables):
            print(f"Table {j+1} on page {i+1}:")
            for row in table:
                print(row)
```

**3. Convert, combine and export.** Each non-empty table becomes a pandas DataFrame. `table[0]`, the first row, supplies the column names, and `table[1:]` supplies the data. The frames are then concatenated and written to `extracted_tables.xlsx`, but only if at least one table was found.

```python
import pandas as pd

with pdfplumber.open("document.pdf") as pdf:
    all_tables = []
    for page in pdf.pages:
        tables = page.extract_tables()
        for table in tables:
            if table:
                df = pd.DataFrame(table[1:], columns=table[0])
                all_tables.append(df)

if all_tables:
    combined_df = pd.concat(all_tables, ignore_index=True)
    combined_df.to_excel("extracted_tables.xlsx", index=False)
```